After a bad data import, the operator of a recipe-planning app loads last month's database backup. The agent server logs `sealed under a different encryption key`, and she has two keys on file without knowing which goes where.

Self-hosted Claude Managed Agents takes two variables for this, set in the `cma-server-keys` Secret on Kubernetes or the old `.env` on Docker Compose:

- `CMA_STORE__CREDENTIALS_ENCRYPTION_KEY` gets the newest encryption key.
- `CMA_STORE__CREDENTIALS_ENCRYPTION_KEYS_RETIRING` depends on the operation. For a restore, it gets the key that the server had when the backup was taken. For a redeploy of the old release, it gets the new release's value, if there is one.

Her case is a restore, so the key in use at backup time goes in the retiring variable. She then starts the server again.